Enabling fewer tools does not change one data handling status of Claude Managed Agents, the beta product in which Claude works autonomously in sessions. An agent configured with only file tools and an agent with the full agent toolset stand in the same position, because the status reaches every sub-feature of the product. None of those sub-features is eligible for HIPAA.